A data extraction job that forced one specific tool on Claude Opus 5 stops working when its model ID becomes `claude-fable-5-2`: the request returns a 400 error. A job that forced a tool call without naming the tool breaks the same way. Both patterns depend on forced `tool_choice`, with type `tool` or type `any`, and Claude Fable 5.2 rejects those two types even though Claude Opus 5 accepts them.